**Recording where untrusted input enters a program**

A reviewer who maps an attack surface wants to know where input arrives, what it is, which trust line it crosses and what it can touch. Those four questions match the columns `entry_point`, `description`, `trust_boundary` and `reachable_assets`. They form the table titled "Entry points & trust boundaries" in the refined THREAT_MODEL.md that claude-opus-4-7 wrote as sample output for a small C program. The example appears in Anthropic's Claude Cookbook recipe "The vulnerability detection agent" (April 22, 2026), built on the Python Claude Agent SDK.